A developer is reviewing a concert-ticket agent's executor, which sends only structured tab data. He wants to know the words Claude actually reads, and which field feeds each message.

For the tab members of the browser use tool (`browser_toolset_20260801`), the application returns a `browser_state` block listing open tabs, and the API writes the text:

- `switch_tab` yields `Switched to tab {tab_id}` and `close_tab` yields `Closed tab {tab_id}`, both taken from the call's `input.tab_id`.
- `new_tab` yields `Created new tab with tab_id: {tab_id}, URL: {url}. It is now the current tab.`, taken from the entry marked `active: true`.
- `list_tabs` yields `No tabs available` when `tabs` is empty. Otherwise it yields `Available tabs:` and one line per tab, with `(current)` on the active tab only:

```text
Available tabs:
  • tab_id tab-1: "Documentation" (https://example.com/docs) (current)
  • tab_id tab-2: "Pricing" (https://example.com/pricing)
```